A deleted plugin, or another one that doesn't load, can still show up when you look at a Claude Tag Bundle's plugins, and you may include its ID again when updating the list. Such IDs sit in the `plugin_ids` array, next to `bundle_id`, in the response to both reads and updates:

```json
{
  "type": "bundle_plugins",
  "bundle_id": "capp_011CZkZjLP1cWxj5EtMmdgbq",
  "plugin_ids": ["plugin_01Hq3vX8kZcN2mB7pR4tY9wL", "plugin_01Mr2wP7sU3aJ8vX5cY6nS9t"]
}
```

The beta Claude Tag API, available to Claude Enterprise organizations for Claude in Slack, labels this object with the type `bundle_plugins`.